A travel agent's assistant is running a slow fare search when the customer types, "Make it two passengers." Nothing happens for minutes. The app uses async tools on the Messages API, answering the search with a `"running"` result, and its loop wakes only when a call finishes or a time limit passes.

All waiting with async tools happens in the application, so the fix is in the loop: a new user message must end the wait. There are two waiting places to change. One is the hold, when Claude has called the `wait` tool and the application leaves that call unanswered. The other comes after Claude has ended its turn while a call still runs.

Anthropic's reference Python loop handles neither, because it sends only one user message. When adding this, place the user's text after the tool results in the `user` message.